# Design note: a personal `verify` skill that Claude Code runs before commits

**Goal.** I want Claude to run my own checks before committing, in all my projects.

**Mechanism.** From Claude Code v2.1.286, a session that starts with a skill called `verify` or `simplify` in place has commit instructions telling Claude to run it right before each commit, apart from changes to docs or tests. At session start the skill must load from a qualifying location, Claude must be able to invoke it, and `includeGitInstructions` must not be turned off.

**Location.** The enterprise, personal and project locations qualify, whether for a skill or for a same-named `.claude/commands/` file. I ruled out shipping it in a plugin or through my claude.ai account, and I can't lean on the bundled `/verify`, because none of those count. A personal skill is available across all my projects. It lives in the personal skills folder, following the pattern of `mkdir -p ~/.claude/skills/summarize-changes` with the file saved at `~/.claude/skills/summarize-changes/SKILL.md`:

```bash
mkdir -p ~/.claude/skills/verify
```

**File.** Every skill needs a `SKILL.md` in two parts: YAML frontmatter between `---` markers saying when to use it, then markdown instructions that Claude follows when it runs.

```yaml
---
description: Checks pending changes before a commit. Use before committing code.
---

Build the project, run it, and report anything that fails.
```

**Naming.** The command comes from the directory name, or from the frontmatter `name` when one is set. The feature depends on the skill being named `verify` or `simplify`, so I leave `name` out and let the `verify` directory supply it. The `description` helps Claude decide when to load the skill automatically.